Competitive trend analysis with Claude tracks how a competitor's positioning changes quarter over quarter, which helps a sales team anticipate the rival's next moves and adjust its strategy. One approach compares current intelligence with an earlier battlecard, the team's reference card on that competitor. A sample prompt: "Compare our current DataGuard intelligence to the battlecard from Q2. What has changed in their positioning, and should we update our counter-messaging?"